**Someone told me that sending PDFs to Claude falls outside zero data retention. True?**

As a general statement, no. Zero data retention, abbreviated ZDR, has an eligibility status for the feature, and Claude's PDF support is marked eligible.

The eligibility carries one caveat: restrictions apply to Covered Models. That means the answer can depend on which model handles the PDF. If the model you send `document` blocks to is one of the Covered Models, review the restrictions for those models before treating the eligible status as the complete picture for your requests.